**Grep keeps failing in Claude Code, and Claude told me searches are failing. What should I attach to a bug report?**

Attach ripgrep's own error line. Ripgrep is the program behind Claude Code's Grep and Glob tools, and when searches repeatedly end in `The search failed, so this is not a "no matches" result`, a debug log can capture what it reported:

1. From your shell, launch a session using the same flags as the one where searches failed, and add `--debug-file claude-debug.log`.
2. Give Claude the request that triggered the failed search.
3. If the failure comes back, open `claude-debug.log` and look for the line that contains `rg error (signal=`.
4. Put that line in your problem report.